Comparing storage options for a concert-venue seating app's review agents, Paulo needs acceptance criteria. The agents will soon run on several servers that get redeployed often, and their record of subagent work currently sits in a file on one disk.

That file comes from Anthropic's orchestration mode example, a Python script for the Claude API in which `claude-opus-5-6` fans tasks out to parallel subagents. The example journals those runs in a local JSON file, in keeping with its deliberately small size.

For real workloads, a harness typically swaps the file for durable journaling, which sets two requirements. The store must survive process restarts, and it must be safe under concurrent writers across machines. Paulo can reject any candidate that meets only one of them. The journaling pattern itself carries over from the example unchanged, and only the store underneath it is replaced.